**`CLAUDE_CODE_DISABLE_DANGEROUS_RM_TIMEOUT`**

`CLAUDE_CODE_DISABLE_DANGEROUS_RM_TIMEOUT=1` turns off the timeout on Claude Code's dangerous `rm` prompt. That timeout came in Claude Code 2.1.281 (September 23, 2026) and applies in `--dangerously-skip-permissions` and in auto mode. Without the variable, the prompt waits 2 minutes for an answer and then denies the command with a rewrite hint, so that unattended sessions keep going.

```bash
CLAUDE_CODE_DISABLE_DANGEROUS_RM_TIMEOUT=1
```